**A command-line tool in my Claude Code session has its own login token. Will the self-hosted Agent Proxy pass it along?**

It can. A program in a session can send any sign-in it is able to read, such as a `.netrc` entry or a command-line tool's token, to an allowed HTTPS host. If the proxy adds no saved credential for that host, it forwards the sign-in. The session's own `Authorization` header is forwarded only to the request's own host.

The proxy removes the header in some cases: on plain HTTP, on github.com and certain GitHub hosts, on Anthropic's domains other than `api.anthropic.com`, by default when it adds a saved credential, and on every decrypted request if you strip `Authorization`.